The head of sales enablement likes that reps build their own Claude workflows, but she wants someone to look over each one before the whole company can install it, including any later edits.

The "Requires review" option of the Publishing setting does this in Claude Team and Enterprise organizations. An owner sets it in Organization settings > Plugins & skills, in the "Policy" tab, under "Publishing".

With "Requires review" selected, users can submit skills (packaged workflows) and plugins to the organization's library, and an owner must approve each one before it is published. Every later version goes through the same review, so a rep's update waits for approval just as the first submission did. When submitting, the user proposes how the item is offered. The owner can accept that proposal or change it while approving.